A debugging script that prints `block.thinking` may show blank lines for Sonnet 5+, Opus 4.7+, Fable 5/5.1/5.2 or Mythos 5/5.1/5.2. On those models the Claude API omits thinking text unless the request asks for it, which leaves each thinking block empty. To see the text, add the `display` key with the value `summarized` to the adaptive `thinking` setting, as in this Python SDK code:

```python
response = client.messages.create(
    model="claude-opus-5-6",
    max_tokens=16000,
    thinking={"type": "adaptive", "display": "summarized"},
    messages=[{"role": "user", "content": "What is 64 * 125?"}]
)
for block in response.content:
    if block.type == "thinking":
        print(block.thinking)
```